# Briefing: What Customers Said About Agent Skills

**Background.** Agent Skills are folders of instructions, scripts, and resources that Claude loads when they are relevant to a task. Anthropic likens them to custom onboarding materials: a way to package expertise so that Claude becomes a specialist in what a user cares about most. On the Claude API, Anthropic's own skills let Claude read and generate Excel spreadsheets with formulas, PowerPoint presentations, Word documents, and fillable PDFs, and developers can write custom Skills for their particular use cases.

**Customer statements.** Anthropic's launch announcement quoted four customer statements. The claims below belong to those customers.

- **Box content.** One statement says "Skills teaches Claude how to work with Box content." It adds that users can turn stored files into PowerPoint, Excel, and Word documents that match their organization's standards, saving hours of effort.
- **Canva.** This statement looks ahead. Canva plans to use Skills to customize agents, which it says opens new ways "to bring Canva deeper into agentic workflows."
- **Notion.** According to this statement, Claude works seamlessly with Notion thanks to Skills, taking users from questions to action faster, with less prompt wrangling on complex tasks and more predictable results.
- **Finance.** A customer reports that Skills streamline its management accounting and finance workflows. Claude processes multiple spreadsheets, catches critical anomalies, and produces reports using the customer's procedures. The stated time saving is specific: "What once took a day, we can now accomplish in an hour."